Suppose you ask for a summary of one message, click another message while the work is under way, and get a result about the second one. This can happen in Claude for Outlook even with the pane pinned, since Claude may act on whichever email you move to mid-task. Two habits guard against it when only one email is the subject: wait on that email until Claude is done, or check which email the output describes.